**Which failure categories should an eval track, and where?**

*Designing the result schema for a Claude app eval. What buckets do you use for failures, and which field holds them?*

Use four classes and attach one to every failed attempt:

- refusal
- harness-or-serving error
- timeout
- genuine failure

For outcomes that were actually graded, such as a refusal, store the class in the row's `grade` or in its `meta`. Harness failures can go in a separate errors sidecar file.

The labels matter because the score column can't distinguish causes. A zero from a refusal and a zero from a wrong answer look identical there, yet they call for different handling.